Whether a request sent through the Anthropic SDK is marked as sampled comes from the sampler configured in your application, and the header holding that flag is produced by your application's propagator. The Claude API reads trace context from the W3C `traceparent` header. So a service built around a different format, B3 for example, should keep its propagator and also register the W3C trace context propagator.